Priya, a product manager at an insurer, needs real numbers before she funds a rebuild that spreads her agent's work across cheaper models. The pattern is task decomposition on the Claude API, and the Claude Cookbook's "Cost Optimization on the Claude API" (August 9, 2026) measured it on a ten-claim eval.

In the saved run, five Haiku subagents gathered facts and one Sonnet call decided. The setup cost $0.0188 per task in the first trial and $0.0187 in the second, about $188 per 10,000 tasks and roughly 90% below the Opus baseline. Each trial used 120 requests.

Accuracy was the catch. The agent scored 9/10 both times, clearing every escalation case but wrongly denying the same routine claim, CLM-003. Priya's proposal should show the savings and the repeated miss together, and note that agent loops are nondeterministic, so her team's results may differ.